**People call Claude Fable 5.1 multimodal. So if I upload a sales chart, it can send back a cleaned-up picture of it?**

Only the first half works. Claude Fable 5.1 (`claude-fable-5-1`) takes text and images as input, and everything it returns is text. You can send the chart image together with a written question, such as which quarter had the steepest drop, and get a written answer. The model's output will not be an image.

If your feature needs a finished picture, split the job. Ask Claude Fable 5.1 for a text result, for example the chart's values laid out as a table or a list of suggested fixes, and have your own code do the drawing.